An apprentice named Tom is handed a plastic enclosure and asks his supervisor which version is "the right one." She replies that there are many acceptable versions, and he wants to understand where the limits on them come from.

The design-space-explore skill in the Claude for Manufacturing plugin has a term for this: a design space. As the skill defines it, a design space is the range of possible designs for a part, bounded on two sides. One side is what the engineers are allowed to vary: wall thickness, rib count, hole pattern, material. The other is what the part must satisfy: envelope, mass, load, cost, manufacturability. The skill notes that a team designing a part rarely has one answer. For Tom's enclosure, the skill would generate many variants of the existing model in Autodesk Fusion from the parameters and ranges the engineer supplies.